A trophy shop's chat agent collects engraving text and sends it to the machine queue through a function. After a very long conversation, a plaque is queued reading "In recognition of twenty ye". The arguments passed the shop's own validation, because a partial string is still a string.

The function is a strict tool (`strict: true`) on the Claude API, where structured outputs hold the input to a JSON schema. Matching the schema doesn't prove that the call is complete. At a stop sequence, a refusal or the context window limit, Claude's response can keep a cut-off call if it matches, and a value inside it can be incomplete.

The stop reason is the check to apply. In Python, with `response` from `client.messages.create`:

```python
if response.stop_reason != "tool_use":
    print(f"Not running tools: {response.stop_reason}")
```

Queue the engraving only when the value is `tool_use`.